# How to link Claude tool spans to sessions, threads and events

OpenTelemetry tool spans from the Claude API and the Anthropic SDK (`anthropic.tool_use`, `anthropic.mcp_tool_use`, `anthropic.custom_tool_use`) carry identifiers for finding where a tool use happened.

1. **Separate session traffic from the rest.** Filter on `anthropic.session.id`. It holds the Managed Agents session ID, and it is missing whenever the tool use happened outside a session, as on the Messages API or in the SDK's Messages tool runner.

2. **Group by thread.** In a session, `gen_ai.conversation.id` is the session thread ID. Don't group on `anthropic.session.thread.id` across all spans: only the SDK spans of the session tool runner set it, and they omit it for a tool use on the primary thread.

3. **Give Messages tool runner loops an ID yourself.** The runner fills `gen_ai.conversation.id` from the `conversation_id` option and leaves it out when you pass nothing. The option is `conversationId` in TypeScript, Java and PHP, `ConversationId` in C#, and `option.WithOpenTelemetryConversationID()` in Go. API spans for a Messages API request never carry the attribute.

4. **Jump to the originating event or block.** Match `gen_ai.tool.call.id` against the ID of the `agent.tool_use`, `agent.mcp_tool_use` or `agent.custom_tool_use` event on Managed Agents. For the Messages API, match it against the `id` of the `tool_use`, `server_tool_use` or `mcp_tool_use` block.

5. **Check how the permission policy ruled.** On spans that the API emits in Managed Agents sessions, and on no others, `anthropic.tool.evaluated_permission` shows the outcome of evaluating the permission policy for that tool use. Its value is `allow` or `ask`.